Priya runs the back end for a tutoring service that schedules lessons as Zoom meetings. One morning she finds that a single notification from Zoom was applied twice, and a lesson record was updated two times for the same change. She wants each change written once.

The partner-built Zoom plugin in anthropics/knowledge-work-plugins addresses this in its `general` skill reference, "Meeting + Webhooks + OAuth Refresh Orchestration". One of its event processing rules is to apply an idempotency key, and the stated purpose is to avoid duplicate state updates. The key lets the app recognize work it has already done. In the guide's flow, the key is saved with the meeting, well before the projection worker, the component that applies webhook events to meeting state, does its update:

```text
  -> persist meeting + idempotency key
  -> Zoom sends webhooks to your ingress
  -> verify signature
  -> enqueue event
  -> projection worker updates meeting state
```